`group` is the part of a Usage and Cost Analytics API (beta) row that holds dimensions, the attributes such as model or workspace by which Claude usage is broken down. It contains every dimension, and those not listed in `group_by[]` are `null`. Next to it, `starting_at` and `ending_at` give the period the row covers. The metrics object changes name with the endpoint: `usage` from `GET /v1/organizations/analytics/usage`, and `cost` from `GET /v1/organizations/analytics/cost`.